Yusuf runs a server for a retail chain with a separate workflow for each of about two thousand stores. Having heard the number 512, he begins splitting the catalog across several servers to stay under it.

The split is unnecessary under SEP-2640, the MCP Skills Extension proposal (created 2026-04-23, status Final). Its two limits, 512 entries in `resources` and 16 MiB (16,777,216 bytes) of total file size, apply to each skill, meaning one directory with its `SKILL.md` and supporting files. They bound a host application's exposure to a single skill. They say nothing about how many skills a server may serve or how many a host must accept. A `skills/list` listing may be arbitrarily large, which is one reason hosts retrieve skill files only on demand. Yusuf should instead keep each store's skill within both limits.